**`workers_polling` across SDK languages**

`workers_polling` appears in the work stats of a Claude Managed Agents self-hosted environment (beta) and tells you whether a worker is connected; look for a value of at least 1. Java and PHP spell it `workersPolling`, while C# and Go use `WorkersPolling`. On the Claude API, run the check on your own machine with your Claude API key in `ANTHROPIC_API_KEY`, not the environment key. In Python, with `environment_id` holding the environment's ID:

```python
import anthropic

client = anthropic.Anthropic()

stats = client.beta.environments.work.stats(environment_id)
print(f"workers_polling={stats.workers_polling}")
```